**Is there a ready-made Claude workflow for explaining why one of our product numbers changed? My manager asks every week and I never have a good answer.**

Yes. Claude Academy has a use case called "Metrics deep-dive to narrative", built for product teams working in Claude Cowork and listed at 10 minutes. It answers three questions: what moved in a product metric, why it moved, and which shipped change caused it. You give Claude your metrics data and a record of what shipped, and it finds the anomaly, segments the data until it isolates the driver, and compares the timing with recent releases. The result is a written "what happened and why" narrative accompanied by charts that support the explanation.